**Quizzes and charts in answers**

Sofia trains new hires and wants Claude to reply with a short quiz or a chart. Her workaround has been asking for plain-text questions and formatting them herself.

In Claude Desktop on 3P (third-party), her administrator can enable `mcpAppWidgetsEnabled`, named "Interactive content" in the app. It is a boolean available since version 4.4212.0, and it lets Claude answer with images or with a chart, quiz, itinerary or other card.

```json
{
  "mcpAppWidgetsEnabled": true
}
```

Three details matter. Claude finds images where web search uses Brave. On the computer, widgets that come from connectors (MCP Apps) appear whether this key is on or off, so turning it off does not hide them. If the organization records Claude's responses with OpenTelemetry, the cards are missing from those records.